**Q: Desktop extension won't install in Claude Desktop. What do I check?**

Three things are worth checking when a desktop extension, the one-click package for a local MCP (Model Context Protocol) server, refuses to install. Start with the app itself and confirm that you are running the latest version of Claude Desktop. Next, rule out a corrupted extension file by downloading it again and retrying with the fresh copy. Finally, look at your storage and verify that the disk has enough free space for the installation. These checks are for the case where the installation itself fails, as opposed to an extension that installs but shows no tools.